Before Claude can answer, Anthropic needs to identify the request, know which model should handle it, receive the text the user entered, and have a cap on the number of tokens (small chunks of text) to generate. Each need maps to an essential field in every request to the Anthropic API: the API key for identification, the model name (for example "claude-haiku-4-5"), the messages list for the input text, and max tokens for the generation limit.